**Q: New to this. In the Claude API I keep seeing "organization webhook endpoint." Which of our workspaces does it live in?**

None of them. An organization webhook endpoint is owned by the organization itself, as opposed to being attached to one of the organization's workspaces. The Claude API represents it as a `BetaOrganizationWebhookEndpoint` object, and you change one with `POST /v1/organizations/webhooks/{webhook_endpoint_id}`. That path holds the endpoint's ID and no workspace ID.

A few conditions apply. The feature is in beta, and each request needs the header `anthropic-beta: webhooks-2026-10-07`. Anthropic enables it organization by organization, and requests return `404` until yours is enabled. Organizations with HIPAA readiness enabled cannot use organization webhook endpoints.